# Handoff note: the elapsed-time experiment

You are inheriting our attempt to make the Claude agents finish sooner. Here is what you need.

**The technique has two parts.** Every request shows the model how much time has elapsed, and the model is told that time matters. That message can sit in the first `user` message or in the system prompt.

**Do not promise a single number.** Anthropic's results on the typical (median) task differ a great deal by workload:

| Workload | Time saved | Other effects |
| --- | --- | --- |
| DRACO research tasks, single Claude Opus 5.5 agent at `medium` effort | 47% | Cost down 60%, average score down 4.1 points |
| HLE | 14% | |
| Internal physics set | 7% | Score down 3.0 points |

Our tasks could land near either end, so score them with and without the two changes before anything ships.

**Include a `low` effort run for comparison.** In the same measurements, lowering effort to `low` saved more time and more money than the elapsed-time changes did, and it lost more score.

**For the multi-agent version, start from working code.** The Claude Cookbook recipe "Multi-agent teams under latency pressure and budgets" applies both changes to a team of agents. It lives at `patterns/agents/latency_multi_agent.ipynb` in the `anthropics/claude-cookbooks` repository.

**Log how often the lead delegates.** Anthropic's elapsed-time measurement also covered a team, and its lead agent rarely started helpers. Count helper starts in our runs so that we know whether we are really measuring a team or mostly one agent.